# On-call runbook: the "set served version" step of a plugin release failed

**Scope.** This runbook covers a release job for an organization-owned plugin in a Claude Enterprise organization that has content scanning turned on. The step calls the Plugins API with an Enterprise Admin API key holding `write:plugins`:

```http
POST /v1/organizations/plugins/{plugin_id}

{"served_version_id": "<version to serve>"}
```

The request promotes a newer version or rolls back to an older one. It also sets `served_version_pinned: true`, which is permanent: later requests can move the pin but never remove it.

**Match the response to the target version's `content_scan`.**

| Response | State of the target version |
| --- | --- |
| Allowed | `null`, or `completed` with `pass` or `warn` |
| `409 scan_pending` | `status` is `processing` |
| `400 scan_failed` | `completed` with `fail` or `unknown`, or `errored` with a `reason` other than `scan_unavailable` |
| Depends on a fresh check | `errored` with `reason` `scan_unavailable` |

In the last case the request checks the scan again and the result determines the response. It returns `503` if the result is still unavailable and `400 scan_failed` if the scan could not run. While a version shows `scan_unavailable`, the API response does not reveal whether members are denied the plugin.

**Do not disable the step because the right version is already served.** No field shows whether the pin was last set through the API or in claude.ai, so the job sends the request on every run. Each successful request sets the pin through the API again and cancels any wait, meaning a stored version that was waiting for its scan. Treat a pin set through the API before November 8, 2026, as set in claude.ai until a successful request replaces it.